**Tokens from a third-party identity provider**

Suppose an MCP server relies on a third-party identity provider to sign its tokens, and Claude shows "Authorization with the MCP server failed" when someone connects it. One thing to compare is the identity that signs the tokens against the URL advertised in the authorization server metadata. If the two differ, validation can fail. The problem is called an issuer mismatch, and the metadata field that has to agree with the signer is `issuer`.